A request arrives with the diagnosis written out in words and only the first few characters of its code legible. The authorization coordinator needs the full code and wants to know whether it can be billed. The ICD-10 MCP connector, which works with diagnosis codes, handles both steps, as set out in the Healthcare MCP Tool Reference of Anthropic's Prior Authorization Review Skill in `anthropics/healthcare`.

`icd10_search_codes` is the connector's primary entry point. It searches diagnosis codes by clinical description, symptom, condition or partial code, so either the written diagnosis or the legible characters can start the search. Once a candidate turns up, `icd10_get_details` gives comprehensive information on that specific code: its description, billability, chapter placement and coding guidance. The billability information answers the coordinator's second question.